Priya, a product lead at a logistics startup, opened the files of a plugin that her team was about to adopt and kept finding odd labels with two tildes in front. She wondered whether a product name had been left out by mistake.

Nothing was missing. The files of the product-management plugin in Anthropic's knowledge-work-plugins repository on GitHub write `~~category` as a placeholder. It stands for whatever tool the user connects in that category. A reference to `~~project tracker`, for instance, might mean Linear, Asana, Jira, or any other tracker that has an MCP server, which is the connector through which the plugin reaches a tool.

Priya's team tracks its work in Jira. Once she connects it, each mention of `~~project tracker` in the plugin's files refers to Jira for her.